Being ready on the first day of a new model's arrival can be a matter of design rather than luck, and that is the claim made in the description of the Code with Claude fireside between Vercel's Guillermo Rauch and Angela Jiang of Anthropic. The model in question was Opus 4.5. The description states that when it landed, the product that was ready on day one, deliberately so, was v0.